**Q: How does Oracle's Databricks-to-AIDP plugin go about a migration? Does anything get run on the target platform, or is the code just converted?**

Code does get run. The Oracle AI Data Platform Workbench Databricks Migrator, Oracle's plugin in the Claude plugin marketplace, works in two passes according to its listing. Pass 1 is a dependency rewrite. Pass 2 goes cell by cell with Claude: it executes, verifies and fixes on a live Oracle AI Data Platform (AIDP) cluster. Oracle's own summary reads "Pass-1 dependency rewrite + Pass-2 cell-by-cell execute/verify/fix on a live AIDP cluster with Claude." The rewriting of dependencies comes first, and the execution and checking on AIDP follow in the second pass.